A lab informatics engineer has an instrument export with dozens of columns and must convert it to Allotrope Simple Model (ASM) format, which groups data into nested documents. She keeps stalling on where each column belongs. The Field Classification Guide in the instrument-data-to-allotrope skill, part of the bio-research plugin in the anthropics/knowledge-work-plugins repository, offers a nesting-decision quick reference. It asks what each field is about and gives four branches:

- The sample being measured, which leads to the `sample document`.
- Instrument settings, which lead to the `device control aggregate document` or, for vendor-specific ones, the `custom information document`.
- A measurement value, which sits directly on the measurement document.
- A transfer operation type, which is replaced by one paired measurement with source and destination fields.

The guide warns that flattening fields that should be nested breaks schema compliance and loses semantic context.